`k12-lesson-differentiation`, an agent skill in the anthropics/k12-teacher-skills repository and included with Claude for Teachers, starts from a lesson that already exists. It adapts that lesson into tiered versions for students who are below, at and above proficiency level, and it also adapts the lesson for specific student needs. The core content is kept consistent from one tier to the next.